An operations engineer at a small publishing house wants to talk to Anthropic's hosted agent service from a bare shell, with no SDK installed. He needs the address and the headers.

For Claude Managed Agents, the launch-your-agent reference `cma-api.md` sets the base URL to `https://api.anthropic.com/v1` and sends four headers: the API key, the API version, the beta flag and the content type. The key is created at platform.claude.com under API keys and loaded here from a `.env` file. This setup is run in every terminal:

```bash
set -a; source .env; set +a
BASE=https://api.anthropic.com/v1
H=(-H "x-api-key: $ANTHROPIC_API_KEY" -H "anthropic-version: 2023-06-01" \
   -H "anthropic-beta: managed-agents-2026-04-01" -H "content-type: application/json")
```

Later curl calls reuse `$BASE` and expand the header array as `"${H[@]}"`, so each request stays short.